A solo app developer browsing the Claude marketplace finds a plugin that reports on documentation sessions from inside Claude Code. She has never used the service behind it and wonders whether she can simply sign up that afternoon and begin checking her account.

The listing for the Fibtec DocuGen plugin addresses this directly: "DocuGen is in pilot: access is by request." According to that listing, DocuGen is not open to everyone yet, so her first step is to request access rather than assume it is available. The plugin checks a user's DocuGen credit and the status and delivery facts of their documentation sessions, and it is read-only, so it reports on DocuGen activity without uploading, starting, spending or downloading anything. Whether she can use DocuGen at all depends on that access request during the pilot.